An engineer at an accounting-software company notices `s3:DeleteObject` in one of the roles Anthropic uses on the company's S3 bucket. He asks whether routine upkeep could permanently destroy retained Claude data.

The role is `anthropic-efs-${RoleDigest}-maintenance` in the Enterprise Frontier Safeguards (EFS) CloudFormation template; `RoleDigest` is the 20-character value that makes the stack's role names unique. It reads, writes and soft-deletes objects under `slab/`, `media/`, `slab-manifest/` and their `safeguards-data/` counterparts:

```yaml
Action: ["s3:GetObject", "s3:GetObjectVersion", "s3:PutObject", "s3:DeleteObject", "s3:AbortMultipartUpload", "s3:ListMultipartUploadParts"]
```

The bucket has versioning enabled, and `s3:DeleteObjectVersion` is missing from that list, so this role never removes an object version. It also reads inventory reports under `inventory/` and `safeguards-data/inventory/`, and reads bucket configuration such as versioning, lifecycle, encryption and the bucket policy. Versions can still go by another route: lifecycle rules expire noncurrent versions under `slab/` and `media/` after 3 days.